An enterprise may need Claude to reach local files, connect to Slack, Google Workspace, or M365, follow repeatable workflows that the organization curates and governs through plugins, and run scheduled tasks on a cadence. The product that combines these four capabilities is Claude Cowork. Within Anthropic's Claude lineup it stands alongside Claude Code, the API, and Chat in Claude.ai, and this combination is what distinguishes it for enterprise use. Work on local files needs the Claude Desktop app.